**Looking up deployment runs in the Anthropic Python SDK**

A developer who wants to read deployment runs from Python has two GET requests available in the beta API. A single run lives at /v1/deployment_runs/{deployment_run_id} and comes back as a `BetaManagedAgentsDeploymentRun`. The collection lives at /v1/deployment_runs and comes back as `SyncPageCursor[BetaManagedAgentsDeploymentRun]`. The Anthropic Python SDK wraps these requests as `retrieve(deployment_run_id)` and `list(**params)` on `client.beta.deployment_runs`, where `client` is the SDK client and `**params` stands for keyword arguments.

```python
page = client.beta.deployment_runs.list(**params)
one = client.beta.deployment_runs.retrieve(deployment_run_id)
```